An approver deciding on a partly off-playbook NDA gets a report in three parts. First come one-line edits; next, the flagged items, each with its section number, description, reason for the flag, risk ratings and likely resolution; last, a table of passed checks headed "Everything else". The resolution line reads:

```markdown
   Likely resolution: [accept / push back on X / depends on deal context]
```

If the approver accepts the flagged items, the NDA goes to signature. Claude follows this YELLOW template under the nda-review skill of the commercial-legal plugin in Anthropic's claude-for-legal repository.